Leave an account untouched when its stored address fails your own comparison, even though the database returned it as a match. Databases can treat different addresses as equal, and trusting that result could put a user inside someone else's account. Query without regard to case using the `email` claim from the ID token, then test every result against that claim in application code. This lookup followed by a comparison is how the Sign in with Claude beta matches email addresses.